Porting a travel booking site's front end to a new component library is the job of one agency's coding agent. Claude Fable 5.1 acts as the lead agent, the model that plans the work, and it hands individual pages to subagents, helper agents that each take one piece. The agency's harness, the code that runs the agent loop, freezes the lead whenever a helper starts and unfreezes it when the helper finishes.

Anthropic's prompting guidance for Claude Fable 5.1 advises against that design: when a coding agent lets the model delegate to subagents, the lead should not be forced to stop and wait for each one. The agency can remove the freeze by having the launch tool return immediately and delivering results later. On coding tasks, this lowers average time to completion at similar quality, token usage, and cost.